One coding interaction with Claude in Claude Code is called a session, and a session has an ID such as "cse_01HX...". To see session creations in an organization's compliance records, query the Compliance API endpoint `GET /v1/compliance/activities` and read `session_id` on the matching entries. The activity type that marks a session's creation is `ccr_session_created`.